growth-pulse, a skill in Anthropic's Small Business plugin, gives Claude three readings about products, sentiment and the funnel. If one product carries the whole revenue trend, the skill says growth is more fragile than the total suggests. If sentiment drops while revenue holds, it treats that as the early warning that shows up in revenue two months later. And it says a funnel stage with a sharp drop-off is usually worth more than any new campaign.